Two `precondition` blocks in `customer-bucket-setup.tf`, the Terraform file for a customer-held Amazon S3 bucket under Enterprise Frontier Safeguards (EFS) on Claude Platform, stop an apply and leave everything unchanged when an input is inconsistent. The one on the bucket compares the AWS provider's region with the `region` variable. The one on the bucket policy compares the external ID, built from `organization_id` and `user_profile_id`, with the value kept from an earlier apply.

```hcl
condition = local.provider_region == var.region
condition = terraform_data.first_external_id.output == local.external_id
```

Anthropic's published copy is for review only. A customer runs only the file that comes from the Claude Console.